**Q: Our approvals go back through a signed HTTP POST from our own service, not through the SDK. Which ID ties the reply to the right request: `toolUseID`?**

Use `requestId`. In the Claude Agent SDK for TypeScript, the `canUseTool` permission callback receives `requestId`, which is the `request_id` of the `control_request` envelope. Any `control_response` that your application sends outside the SDK, such as your signed POST, must echo this value so the Claude Code process can match the reply to the request. `toolUseID` is a different thing: it identifies the tool call within the assistant message.

Once your own response has been sent, return `null` from the callback so the SDK skips writing one. Both `requestId` and the `null` return require Claude Code v2.1.199 or later.